A copyright holder who is confident that a use is "not fair use" still has to consider the question before sending a DMCA takedown notice, and should be able to prove having done so. Anthropic's ip-legal takedown skill, in the claude-for-legal repository, frames the duty as a step of consideration rather than a ruling on whether the use is fair. The authority that the skill cites for it is a 2015 Ninth Circuit decision, *Lenz v. Universal Music Corp.*, 801 F.3d 1126 (9th Cir. 2015).